AgentPhone, the Claude marketplace connector that gives AI agents a phone line, exposes its key capabilities over MCP (the Model Context Protocol, through which Claude calls external tools). Its listing sorts them into five groups: phone numbers, messaging, calls, agents, and contacts and usage. Contacts and usage count together as a single group covering the address book and usage tracking.